Submit, wait, read: an asynchronous Claude job written in Go moves through those stages in order. Submission returns a batch with an ID. Waiting means fetching that batch again until its processing status shows it has ended. Reading means iterating a stream of per-request results. In the Go SDK for the Message Batches API, the stages map to three methods of `client.Messages.Batches`:

```go
client.Messages.Batches.New(ctx, newParams) // submit
client.Messages.Batches.Get(ctx, id, anthropic.MessageBatchGetParams{}) // poll
client.Messages.Batches.ResultsStreaming(ctx, id, anthropic.MessageBatchResultsParams{}) // read
```

`newParams` is an `anthropic.MessageBatchNewParams`.